**Anatomy of `mcp_tool_listing`**

`mcp_tool_listing` names one Model Context Protocol (MCP) server in `mcp_server_name` and records, in `tools`, what that server returned when asked for its tools. Messages API responses from the beta MCP connector start with these blocks under `mcp-client-2026-09-15` or `mcp-client-2026-11-21`, one per server that the API asked while producing the response.

```json
{
  "type": "mcp_tool_listing",
  "mcp_server_name": "example-mcp",
  "tools": [
    {
      "name": "echo",
      "description": "Returns the text it receives.",
      "input_schema": {
        "type": "object",
        "properties": { "text": { "type": "string" } },
        "required": ["text"]
      }
    }
  ]
}
```